Of the three extensions required on your own certificate authority (CA) certificate for a Claude Enterprise MCP tunnel, only one has a critical marking written into its requirement. `KeyUsage` has to include `keyCertSign`, and `SubjectKeyIdentifier` has to be present. The one that must be marked critical, and must also read `CA:TRUE`, is `BasicConstraints`.